**Four misconceptions about calling the Claude API from AKS with Entra Workload Identity**

*"The token file in the pod goes straight to Anthropic."* On the Entra-mediated path it does not. A pod on Azure Kubernetes Service (AKS) first sends the Kubernetes-projected token at `AZURE_FEDERATED_TOKEN_FILE` to Microsoft Entra's token endpoint, as the assertion in a federated `client_credentials` request. The Entra access token it receives is then exchanged at Anthropic's `POST /v1/oauth/token`. Presenting the projected token directly is a separate path, in which the cluster's OIDC issuer is registered with Anthropic instead of the Entra tenant.

*"The Entra request has to be written by hand."* A workload that already uses the Azure Identity client library can get the token from `DefaultAzureCredential` with the scope `api://<APP_ID>/.default`. The library handles the Entra exchange, reading `AZURE_FEDERATED_TOKEN_FILE`, `AZURE_CLIENT_ID` and `AZURE_TENANT_ID`. Its token still goes to the Anthropic SDK's identity token option.

*"That option has one name in every SDK."* Each language spells it differently:

- Python: `identity_token_provider`
- TypeScript: `identityTokenProvider`
- PHP: `identityProvider`
- C#: `IdentityTokenProvider`
- Go: `option.WithFederationTokenProvider()`
- Java: `IdentityTokenConfig`
- Rust: `.identity_token()`

*"The federation rule's audience is the scope string."* The scope and the audience share a GUID but are different strings. `<APP_ID>` is the client ID of the app registration that represents the Claude API audience. Wrapped as `api://<APP_ID>/.default`, it asks Entra for a token addressed to that audience. For v2.0 tokens, the Anthropic federation rule's `match.audience` is the `<APP_ID>` GUID itself. Decode a real Entra token and use its exact `aud` value.